Each `browser_state` block in a batch, meaning several browser calls issued in one turn, attaches to the result of the call during which the change occurred. The block is the application's report of open tabs and side effects for the Claude API's browser use tool (`browser_toolset_20260801`). Tab-management members (`new_tab`, `switch_tab`, `close_tab`, `list_tabs`) add a requirement: every successful result has its own block, even when an earlier result in the same turn reported the same state.